**What should I measure to decide between the two prompt cache lifetimes for a Claude Sonnet 5.5 agent?**

Count the share of turns that follow a long pause. The 1-hour duration has a higher write price, while the 5-minute cache can expire during a pause and need rewriting. Anthropic ran a 20-issue triage job on Claude Sonnet 5.5 on September 24, 2026, three runs per setting, and compared the 5-minute setting's average cost with the 1-hour setting's:

- No pauses: 19% cheaper.
- 5% of turns paused: 5% more expensive, a gap within run-to-run variation.
- 10% of turns paused: 54% more expensive.

The pauses in the 5% and 10% schedules lasted 6 to 32 minutes.